US-only inference is an organization setting that changes the usage rate on a Claude Enterprise plan. With the setting turned on, usage is billed at 1.1x standard API rates for Claude Opus 4.6, Claude Sonnet 4.6 and later models. The multiplier applies to self-serve Enterprise plans and to sales-assisted Enterprise plans alike.